# How to Sequence the Web Campaign SDK and the Video Client

These steps follow "Web Lifecycle and Event Model", a Contact Center web reference in the Zoom plugin. That plugin is a partner-built Claude plugin in the anthropics/knowledge-work-plugins repository on GitHub. The reference sets out four runtimes in all. Two are covered here, the Web Campaign SDK Runtime and the Video Client Runtime, while the other two are the Contact Center App Runtime (Zoom Client) and the Smart Embed Runtime.

## Web Campaign SDK

1. Load the script, supplying an API key.
2. Wait for the `zoomCampaignSdk:ready` event. Method calls come after this step in the reference's order.
3. Call the methods you need. The reference lists five: `open`, `close`, `show`, `hide` and `endChat`.
4. Subscribe to SDK events, and unsubscribe from them.

Order matters in step 2. A page that calls `open` straight after loading the script has skipped the wait for `zoomCampaignSdk:ready` and no longer matches the sequence the reference gives.

## Video Client

1. Create the client.
2. Initialize it with an entry identifier. Metadata can be passed at this step too, and it is optional.
3. Start video.
4. Handle the `video-start` and `video-end` events.

Both sequences have four steps and both finish with events, but they differ in what they need up front. The Web Campaign SDK takes its API key when the script loads, in step 1. The Video Client takes its entry identifier at initialization, in step 2, once the client exists.